**Replacing `/doctor` with your team's version, and checking that it worked**

To have `/doctor` in Claude Code follow your own instructions, create a skill named `doctor` at the project, personal, or enterprise location. Your skill then runs in place of the one Claude Code includes, known as a bundled skill. Two limits apply. Names that Claude Code reserves can't be taken over this way, and the alias `/checkup` keeps running the bundled version. For confirmation in a local terminal session, open the list that leaves bundled skills out and find yours in it; the command for that list is `/skills`.